A design lead's AI agents now work mostly on their own, yet her day is broken up by their scattered questions, each about a thread she barely remembers.

An Anthropic engineering leader's coaching, described in Anthropic's article "Building effective human-agent teams," addresses this. Once his agents were more independent, he coached them to treat human attention as the scarce resource it is. He asked for three things: batch questions so they can be answered in a single pass, repeat key context to get a human up to speed quickly, and limit how many things each human sees at once. The article explains that helping agents communicate well ensures they remain helpful and effective. The design lead can give her agents the same three instructions, asking for grouped questions that each restate the relevant background.